New hires on Yuki's analytics team spend their first afternoon following a chat thread that explains how to hook Claude Code up to the team's external tools inside the shared dev container. Yuki wants those connections to arrive with the repository.

The connections are MCP (Model Context Protocol) servers, and the way to make them available inside a dev container is to define them at project scope. That means a `.mcp.json` file at the repository root, checked in alongside the dev container configuration.

Two supporting steps depend on the server type. Local stdio servers may depend on binaries, and Yuki installs those in the Dockerfile so they exist in the container. Remote servers are reached over the network, so she adds their domains to the network allowlist.